Rows keep failing to load into a solar installer's data warehouse. The table for Claude organization events has required columns for IP address and user ID, and some records from the Compliance API Activity Feed arrive without them.

Those records are valid. Every activity has an actor, and the discriminator `actor.type` says which kind it is and therefore which fields to expect. `actor.user_id` and `actor.email_address` are present when `actor.type` is `user_actor`. `actor.ip_address` and `actor.user_agent` are absent on some actor types, with `anthropic_actor` and `scim_directory_sync_actor` as two examples.

The loader should read `actor.type` before touching any of the four fields. It fills the user ID and email columns for `user_actor` records, and it treats the IP address and user agent columns as optional, because those two named types are not necessarily the only ones that omit them.